Priya manages laptops for an architecture firm that runs Claude Desktop through Amazon Bedrock. Years ago she restricted which directories Claude could open, and she assumes that rule will fall away when the firm moves to Claude Enterprise, like the other cloud provider settings.

That restriction is the `allowedWorkspaceFolders` key, and it is an exception. Most cloud provider keys stop applying in Claude Enterprise, but this one still applies there and limits which folders the migration brings along. Tasks in Claude Enterprise open without any folder that is outside the list.

Where the list lives matters. It counts when it sits in the policy or profile itself. If only a bootstrap server sends it, it doesn't reach Claude Enterprise until Priya copies it into the policy or profile. She should review the list before she keeps it or copies it.